A drone maker wants a bill of materials pulled from engineering notes: assemblies hold subassemblies, which hold parts, to any depth. The natural design is a component that contains more components.

Structured outputs on the Claude API (JSON that follows a schema you send) don't support recursive schemas. Recursion through `$defs` or `definitions` returns a 400 error. A root reference, `"$ref": "#"`, placed outside them is accepted, but that acceptance doesn't make recursion supported. Ask for a flat array in which every item names its parent:

```json
{
  "type": "array",
  "items": {
    "type": "object",
    "properties": {
      "part": { "type": "string" },
      "parent": { "type": ["string", "null"] }
    },
    "required": ["part", "parent"],
    "additionalProperties": false
  }
}
```

The top assembly carries `null`, and the application rebuilds the nesting from the parent names. Some rules and limits vary on Claude 5.5 and earlier models.